A penetration tester hired by a publisher asks what keys a thief would find after breaking into the place where the company's AI assistant does its work. For Claude Cowork's remote sessions, Anthropic Deputy CISO Jason Clinton's answer is that connector authorization tokens are not there.

In "Zero risk isn't the job: a CISO's guide to agentic AI," he says Anthropic holds one principle constant: the environment the agent loop runs in should never hold a credential worth stealing. In remote sessions, the loop runs in an isolated, temporary sandbox on Anthropic-managed infrastructure. Connector calls are made via a reverse proxy that injects the real credentials, so the tokens never enter the sandbox and it never holds a credential that can be exfiltrated. Clinton presents this sandboxed execution as the way to keep the agent's working environment away from production credentials.